A warehouse robotics startup has a leaked credential for the MCP tunnel between Claude Enterprise and its fleet telemetry servers. An Owner opens the tunnel's page to revoke it, looks for a **Connect tokens** section, and finds none.

The missing section marks a tunnel that starts with a different procedure: the response for a research preview tunnel. Any one of three signs on the tunnel's page sends the Owner there:

- a **Beta** badge
- a **Beta token**
- no **Connect tokens** section

This is the first case to check after a token is found exposed or suspected of being copied. It comes before the second case, which asks whether both kinds of token (setup and connect) or anything else, such as stored keys or a host, could be exposed.